A climbing gym's route-setting helper was asked to plan next week's bouldering wall, and its reply ended with a request to list a folder. The developer had written no instruction to look at saved notes and suspected a bug.

This is the expected first step of Claude's memory tool. On the Claude 4 and later models that support it, such as `claude-opus-5-6`, Claude automatically checks its memory directory before starting a task once the tool is enabled. The check arrives as a `tool_use` block, which is Claude's request for the application to run an operation:

```json
{
  "type": "tool_use",
  "id": "toolu_01C4D5E6F7G8H9I0J1K2L3M4",
  "name": "memory",
  "input": {
    "command": "view",
    "path": "/memories"
  }
}
```

The gym's application answers by listing what it has stored, returns that in a `tool_result` block, and sends the conversation back so Claude can continue planning the wall.